Claude Sonnet 4.6, Sonnet 5, Sonnet 5.5 and Sonnet 5.6 share the same limits: a context window of 1M tokens and max output of 128K tokens. The two earlier versions are smaller. Claude Sonnet 4.5 and Claude Sonnet 4 have 200K tokens of context and 64K tokens of output, cost $3 input and $15 output per million tokens, and are retired except on certain cloud platforms.